**Generic network error when an older Claude Code reads artifacts behind a proxy**

*Question:* My teammate and I share a proxy. When Claude reads an artifact, she sees "proxy refused the connection" with an HTTP status, while I get a vague network error. Could it be the same failure?

*Answer:* It could be, so compare your Claude Code versions. Before v2.1.238, Claude Code reported a proxy's refusal to tunnel to the artifact content host, `*.frame.claudeusercontent.com`, as a generic network error. From v2.1.238 on, the refusal is named and carries the proxy's status, as in:

```text
artifact content fetch failed (proxy refused the connection: HTTP 403)
```

If you run a version older than v2.1.238, a refused tunnel is one possible cause of your generic error.